A catering company's event planner shows a green light when its agent is busy and an amber one when a human must act. A menu substitution has been awaiting the chef's confirmation for minutes, but the light stays green.

The status is accurate for Claude Managed Agents with async tools (beta, header `managed-agents-2026-04-01`), where the agent's scripts make tool calls. A thread stays `running` while the agent responds, a script computes, or the server runs a call, even when another call waits on you. A script still totaling ingredient quantities is enough. The session goes idle only when no thread is `running`.

Async tools add no status, stop reason, or event type; they change the points at which a thread's status changes. The existing status handling still parses everything, but green can't be read as "nothing needs the chef."